Priya owns a cleaning company and has read plenty of reports that end by telling her to keep an eye on her finances. She wants to be told what to do before the day is over.

The "#1 Priority" section of the Business Pulse report is meant for that. The output template of the business-pulse skill in Anthropic's Small Business plugin asks for "One specific thing to act on today" and tells Claude to name amounts, people and deadlines.

The template shows the contrast with an example. Vague advice like "review cash flow" is rejected. The wording it wants looks like this: "The USD 4,200 invoice from Acme Corp is 23 days overdue. Call Sarah Chen at 415-555-0192 today." Priya's version would likewise hold a single action, with the sum, the person and the timing spelled out.